Evaluations of the same kind of file keep coming back inconsistent for a used-bicycle marketplace. An agent exports listings to CSV, and one run passes while a near-identical one fails. The checklist that the developer wrote has a single line: "The data looks good."

That line is the likely cause. In Claude Managed Agents (beta), an outcome is judged by a grader, an evaluator that scores each criterion of the rubric independently. When a criterion is vague, the evaluations turn noisy. The remedy is to rewrite the rubric, which is a markdown document, as explicit criteria that can each be graded:

```markdown
# Listings Export Rubric

- The CSV contains a price column with numeric values
- Every row has a frame size
- Each listing ID appears only once
```

Each bullet names something that the grader can check in the file.